**Q: Equity-research plugin, `model-update`, no ticker given. Claude asks me instead of guessing, correct?**

Correct, that is what the command instructs. In Anthropic's anthropics/financial-services repository, the equity-research plugin's `model-update` slash command, which updates a financial model with new data, covers both cases in two sentences:

```
If a ticker is provided, use it. Otherwise ask the user which model to update and what changed.
```

When you supply a company ticker as the argument, Claude is told to use it. When you leave it out, Claude is told to put two questions to you: which model needs updating, and what has changed. The changes the command is written for are new earnings, guidance, or revised assumptions.